`Remote Control got an unexpected server response` is a Claude Code message about Remote Control, which lets claude.ai/code or the Claude mobile app drive a session running on your machine. It means the Remote Control server accepted a request, but its reply came in a form that the installed version of Claude Code couldn't read. The unreadable reply arrives at one of two points: while Claude Code is creating the remote session, or while it is fetching that session's credentials.